Marisol builds an internal assistant for a logistics company on the Claude Agent SDK. Every prompt she sends carries the same three paragraphs on how to read freight invoices, even when the request has nothing to do with invoices, and the pasted text keeps drifting out of sync between scripts.

Agent Skills are made for this kind of know-how. A skill gives Claude a specialized capability, and Claude invokes it when it is relevant to the request. Marisol would package the invoice procedure as a `SKILL.md` file, which holds the instructions, a description and, if she wants them, supporting resources. Her prompts could then drop the pasted paragraphs. In the Claude Agent SDK a skill is a file on disk in its own directory, for example `.claude/skills/<name>/SKILL.md`, and the SDK discovers it from the filesystem setting sources it loads.